Amara, a former high school teacher now studying law, used to break down standardized tests for her students and wants to know what a careful reading of an old law final should capture. The exam-forecast skill in the claude-for-legal law-student plugin has a checklist that it applies to each past exam.

It records format: number of questions, length, time limit, and open or closed book. It records subject coverage and the proportion each topic takes. It classifies question style as issue-spotter, single-issue deep, policy essay, short-answer MBE-style, or a mix. It notes fact-pattern density, ranging from fact-heavy hypotheticals to policy prompts with no facts, and recurring traps, such as always asking about the exception rather than the rule. It also records the policy vs. doctrine ratio and unusual structures, such as an essays + MBE hybrid or a moot court scenario.